# The Four Layers of a Zoom Meeting SDK App on Android

The Zoom plugin is a partner-built Claude plugin for planning, building and debugging Zoom integrations, kept in Anthropic's `anthropics/knowledge-work-plugins` repository on GitHub. Among its references is an Android architecture guide for the Zoom Meeting SDK, stored at `partner-built/zoom-plugin/skills/meeting-sdk/android/concepts/architecture.md`. That guide divides an Android meeting app into four layers: an app UI layer, a meeting orchestration layer, an SDK facade layer and a backend signing service.

**App UI layer.** The first layer listed is the user interface. The guide describes it as a wrapper, which may be an Activity, a Fragment or Compose.

**Meeting orchestration layer.** Second in the list is the layer that coordinates the steps of getting into a meeting. It is modeled as a state machine, meaning a component that is in one defined state at a time and moves between states. The four steps that it covers are init, auth, join and start.

**SDK facade layer.** A facade is a front through which other code reaches a library. In the Zoom plugin's model, the third layer is made up of the interfaces and controllers of `mobilertc.aar`.

**Backend signing service.** The fourth layer completes the model and is the only one whose name places it on the backend.

Each of the first three layers can be recalled by its contents: Activity, Fragment or Compose for the UI; the init/auth/join/start state machine for orchestration; and `mobilertc.aar` interfaces and controllers for the facade.